The statement with the Sid `RequireTls`, in the bucket policy that Anthropic's Enterprise Frontier Safeguards (EFS) CloudFormation template attaches to a customer-held Amazon S3 bucket, rejects any S3 request whose `aws:SecureTransport` value is `"false"`. It covers every principal, every S3 action, the bucket itself and all of its objects:

```yaml
- Sid: RequireTls
  Effect: Deny
  Principal: "*"
  Action: "s3:*"
  Resource:
    - Fn::Sub: "${RetentionBucket.Arn}"
    - Fn::Sub: "${RetentionBucket.Arn}/*"
  Condition:
    Bool:
      aws:SecureTransport: "false"
```

Because the principal is `"*"`, the customer's own users are held to TLS just as Anthropic's roles are.